Claude's Models API reports live capability data for each Claude model. Its responses include the context window, the maximum number of output tokens, and support for features such as thinking, vision, effort and structured outputs. Because the values come from the API at the moment of the query, it is the better choice over a cached table of models whenever the current numbers matter.